An application may find that a turn was answered by a model it never selected. Server-side fallbacks, fallbacks that follow a refusal and routers can all move a Claude API conversation to a different model, and a model from another provider may handle a turn too. The right response is to go on sending the full history, except that a turn with a `fallback` block has its own rule on blocks to leave out. Preserved thinking covers these cases as switches your code doesn't make.